A seven-book fantasy series totals about 700,000 words, and the developer of a continuity checker for novelists wants to load it in a single request to Claude Sonnet 5.6. His old rule of thumb says that a million tokens holds around 750,000 words, so he expects it to fit.

That rule describes models from before the current tokenizer, the component that splits text into tokens. The current tokenizer was introduced with Claude Opus 4.7. On it, 1M tokens is roughly 555k words, or about 2.5M Unicode characters. Earlier models fit about 750k words in 1M tokens.

Claude Sonnet 5.6 has a 1M-token context window, so by this estimate the full series is too long. The checker should split the books across requests and base its size warning on roughly 555k words or 2.5M characters, treating both as approximations.